After two weeks away, the coordinator of a volunteer food bank returns to a shared Todoist account and needs to get his bearings: what the overall picture is, what has happened lately, and who is responsible for what. He also expects to clear out a few stale entries. Beyond its tools for tasks, projects, comments and sections, the Todoist plugin for Claude in the Claude marketplace lists eight more:

```
search
fetch
fetch-object
delete-object
find-activity
get-overview
list-workspaces
manage-assignments
```

By name, `get-overview` matches his wish for the broad picture, `find-activity` matches recent happenings, and `manage-assignments` matches the matter of who does what. `delete-object` is the one named for removal. The tools `search`, `fetch`, `fetch-object` and `list-workspaces` make up the rest of this group.